A consultant ships the same maintenance tool to several client companies that use Claude in Slack. Its "reset" feature empties a configuration and then refills it from a template. At one client, the emptying worked, the refill was refused, and the access was gone.

That client has restricted changes. Some Claude organizations can't add repositories, plugins, credentials or domain entries to a Claude Tag Bundle through the Claude Tag API, which is in beta and available only to Claude Enterprise organizations. Several of these organizations can still remove items, so they might be unable to add back what they take out.

Clearing and rebuilding is unsafe there. Before the tool removes anything from a Bundle, the client should ask its Anthropic account team what the organization can change, and the reset feature should stay off where adds are refused.